Get Artifact Activity, the Claude API endpoint for daily artifact-creation counts by MIME type, can be called from a shell with this curl command:

```bash
curl -G https://api.anthropic.com/v1/organizations/analytics/artifacts \
    -H 'anthropic-version: 2026-10-21' \
    -H "Authorization: Bearer $ANTHROPIC_API_KEY" \
    -d 'date=2026-09-01'
```

The command has four parts: `-G` with the endpoint URL, an `anthropic-version` header set to `2026-10-21`, a bearer token read from `$ANTHROPIC_API_KEY`, and the UTC day to report. That key needs the `read:analytics` scope.